**`streamHandlerExecutor` and `subscribe(..., executor)`: two scopes**

`streamHandlerExecutor` replaces the executor for async streaming across a whole Anthropic Java SDK client, and the second argument of `subscribe()` replaces it for one call.

```java
// Whole client
AnthropicClient client = AnthropicOkHttpClient.builder()
    .fromEnv()
    .streamHandlerExecutor(Executors.newFixedThreadPool(4))
    .build();

// One call
Executor executor = Executors.newFixedThreadPool(4);
client.async().messages().createStreaming(params).subscribe(
    chunk -> IO.println(chunk), executor
);
```

Never hand the same bounded executor to both `streamHandlerExecutor` and `completionExecutor`, the executor that starts async requests and processes their responses. A stream keeps its thread until it ends, so a few streams could occupy all threads and delay every other async call.